**Four checks for a misbehaving ticketing agent**

Concert seat availability sometimes comes back wrong in an event ticketing assistant, and the developer cannot tell whether the seat tool, the script or a fresh workspace is at fault. The assistant uses programmatic tool calling on the Claude API with Claude Sonnet 5, meaning Claude writes Python that calls the tools from a code execution container (`code_execution_20260120` or later).

Four debugging steps narrow it down:

1. Log every tool call and its result, so the flow can be followed in order.
2. Inspect the `caller` field to confirm that a given call was programmatic.
3. Monitor container IDs to make sure the container is being reused as intended.
4. Test the seat tool independently; tools should be tested on their own before programmatic calling is enabled.